**Edits in outreach-composer**

Outreach-composer, from Anthropic's small-business plugin, describes Claude's first pass at an outreach sequence as "a proposal, not a delivery." After presenting the drafts, Claude is told to ask the owner what to change and to expect edits. Each edit is then folded back into the shared voice profile, the saved record of how the owner writes. The skill's reasoning is that a correction made once should not have to be made again.